**`claude mcp add` as a policy test**

`claude mcp add` registers an MCP server in Claude Code, and it is refused when an administrator's `managed-mcp.json` is in effect. That makes it a validation check on a managed machine:

```
claude mcp add --transport http test https://example.com/mcp
```

It should fail with `Cannot add MCP server: enterprise MCP configuration is active and has exclusive control over MCP servers`. No real server has to exist at the URL, because the policy check rejects the command before anything is contacted.